The gotchas file of cash-flow-snapshot, a skill in Anthropic's Small Business plugin, opens with a warning about QuickBooks. According to the file, the accounts receivable (AR) aging report can include invoices that have already been collected, because QuickBooks sometimes shows USD 0-balance invoices in its aging exports. Counting these fully paid invoices as expected money inflates the projection of cash inflows.